# Self-test: true or false on API key headers in version `2026-10-21`

Each statement concerns Anthropic's SDKs or the `ant` CLI in their releases for Claude API version `2026-10-21`.

**1. "The Claude API rejects `X-Api-Key` now."**
False. A key works in `X-Api-Key` or in `Authorization`. The SDKs and the CLI changed what they send, which is now `Authorization: Bearer <key>`.

**2. "A Ruby client redirected from `http://` to `https://` on the same host keeps its key."**
False. The Ruby SDK treats that as a redirect to another origin and removes `Authorization` when it follows it. The API key is in that header, so it is removed as well.

**3. "A keyless TypeScript client behind a credential-adding proxy can keep `"X-Api-Key": null` in `defaultHeaders`."**
False for `@anthropic-ai/sdk` v1. Either that entry or `Authorization: null` was valid in v0, and only `Authorization: null` is accepted in v1.

**4. "Every platform client moved to bearer tokens in this upgrade."**
False. Foundry clients send `X-Api-Key`: `@anthropic-ai/foundry-sdk`, C# `AnthropicFoundryApiKeyCredentials`, Go `foundry.ClientConfig` (or `ANTHROPIC_FOUNDRY_API_KEY`) and Ruby `Anthropic::FoundryClient` are examples. Bedrock clients such as `@anthropic-ai/bedrock-sdk`, C# `MantleAwsClientOptions`, Go `bedrock.MantleClientConfig` and Ruby `Anthropic::BedrockMantleClient` used bearer tokens beforehand.

**5. "`ANTHROPIC_AWS_API_KEY` goes out as a bearer token in Go and Ruby."**
True. It does so with Go `aws.ClientConfig` and Ruby `Anthropic::AWSClient`, and likewise with the Python, TypeScript and PHP AWS clients and the C# `Anthropic.Aws` release that depends on v13.

**6. "A key piped to `ant --api-key-stdin` follows the new rule."**
True. It is handled like a key in `ANTHROPIC_API_KEY`, and the `--debug` log shows `Authorization: Bearer <REDACTED>`.